sec-default, Claude Code's security mod for organizations, remembers model calls so a person's mod cannot run them early, and it forgets a call at `tool.run`, ahead of the hooks beneath it. An earlier call like that one is forgotten at the same time. Other calls last longer: one that was refused, answered by a hook, dropped, rewritten away or routed to another machine stays remembered until the person's next prompt. A prompt queued while a call is under way clears neither that call nor what was rewritten away from it.